**All our proposals are Word files. I figured Claude's `document` block handles any office document, right?**

It doesn't. A `document` block is the Messages API content block that carries a file to Claude, and binary formats such as .docx (Word) and .xlsx (Excel) aren't supported in it. Add a conversion step before the API call and turn each proposal into either PDF or text.

After converting to PDF, you send the result like any other PDF: by URL, as base64 data, or by Files API `file_id`, depending on what your platform allows. If you convert to plain text, upload the file to the Files API with MIME type `text/plain` and reference it by `file_id`.